A football club's secretary wants a common storage space for the new season, and she wants last season's space out of her everyday view without deleting it. These spaces are shared drives, and the google-drive-api skill in Anthropic's claude-tag-plugins repository lists the Google Drive API v3 calls for them.

`GET /drives` lists the shared drives the user is a member of, with the params `pageSize`, `pageToken`, `q` and `useDomainAdminAccess`. `POST /drives` creates one with the body `{"name": "..."}`, but it requires a `requestId` query param that the client generates. The ID exists for idempotency, meaning that a repeated request has the same effect as a single one.

On `/drives/{driveId}`, `GET` reads a shared drive, `PATCH` renames or restricts it, and `DELETE` deletes it. For last season's drive, she sends `POST /drives/{driveId}/hide` to hide it from her default view, and `/unhide` brings it back.